Nadia sells ceramics online. She has Claude send product photos and a short video to her connected storage app, and she pictures them going straight from her phone to that app. She wonders whether anything else is kept along the way.

With file transfers with connectors, a beta feature, files pass through Anthropic's servers. Anthropic keeps a temporary encrypted copy of files you send. It may also keep a temporary copy of some images and videos for safety scanning.

Deleting the Claude chat or session doesn't delete that scanning copy. It's typically deleted within two weeks, unless Anthropic needs to keep it longer for safety or legal reasons. If Nadia clears the chat right after uploading, a scanning copy of a photo or the video may still exist during that period, and the files remain in the storage app.